**Caching saves money, so cache tuning for speed must be free too?**

*I've filed everything cache-related under "savings". Am I missing something?*

You are. Three caching-related ways of cutting Claude API latency add cost: pre-warming, a longer cache duration and keep-alives. Each belongs with the paid latency options, alongside fast mode and hedged requests. Before timing one, look up what it would add on its current live page and compare that with today's cost per task. If the total goes over your cost limit, note the option with its price and mark it as above the limit. Caching changes also need the same proof as any other change: an eval showing that quality held and a measurement showing that the wait fell on your workload.